Getting one printed line of token counts and elapsed time for every level of Claude's token spend needs a client, a loop and a clock. In the Anthropic Python SDK, `started` is captured just ahead of the API call, and subtracting it from a second clock reading yields `seconds`.

```python
client = anthropic.Anthropic()
prompt = "Recommend a caching strategy for a small web app in under 200 words."

for effort in ("low", "medium", "high", "xhigh", "max"):
    started = time.monotonic()
    response = client.messages.create(
        model="claude-opus-5-6",
        max_tokens=16000,
        output_config={"effort": effort},
        messages=[{"role": "user", "content": prompt}],
    )
    seconds = time.monotonic() - started
    details = response.usage.output_tokens_details
    thinking = details.thinking_tokens if details else 0
    output = response.usage.output_tokens
    print(f"{effort}: {output} output, {thinking} thinking, {seconds:.1f}s")
```

Not every model has all five levels. This loop, shown with a substitute prompt, is Anthropic's effort sweep.